**We count every caught Claude API exception as one failed request in our metrics. Is that accurate when we use the SDK?**

It counts failed calls, but not necessarily failed attempts. An error reaches your code only after the SDK's own retries, if there were any, have failed. So one caught exception, such as `anthropic.APIStatusError` in Python, may stand for several attempts. An attempt that failed and then succeeded on an SDK retry never raises an exception in your code.

Remember this if you add retry logic of your own in the handler, since it runs on top of whatever the SDK already tried. Streams are different once they have started: the API has already returned a 200, the error arrives as an error event in the stream, and the SDK doesn't retry that request.